**How to update a deploy job that uses the `ant` CLI and the Ruby SDK**

This procedure applies to `ant` 2.0.0 and the Anthropic Ruby SDK release for Claude API version `2026-10-21`.

**1. Take credentials off the command line.** A value given as a flag shows up in shell history and process listings, so `--api-key` and `--auth-token` no longer exist. Export the key instead, or run `ant auth login`:

```bash
export ANTHROPIC_API_KEY="$KEY"
ant models list
```

An authentication token goes in `ANTHROPIC_AUTH_TOKEN`.

**2. Pipe secrets that live in a secret manager.**

```bash
op read op://vault/anthropic/api-key | ant --api-key-stdin models list
```

The token counterpart is `--auth-token-stdin`. Either flag consumes the whole of standard input, so supply the request body for such a command through flags.

**3. Give the Ruby client one credential.** `Anthropic::Client.new` accepts `api_key:`, `auth_token:`, `credentials:`, or `config:`, and raises `ArgumentError` when it receives two or more. A `nil` argument is treated as not passed.

```ruby
Anthropic::Client.new(api_key: api_key)
```

With a single argument, the client has no fallback to the environment or a profile on disk. Code that passed both a key and a token was sending the key under earlier versions, so keeping `api_key:` preserves that behavior. The platform clients follow their own rules.

**4. Check for blank variables.** When the Ruby client is given no credential, an empty `ANTHROPIC_API_KEY` or `ANTHROPIC_AUTH_TOKEN` is now skipped as unset. A blank key formerly blocked the token and all later sources.